**Our gateway attaches `fallbacks` only during peak hours. Any trouble if a Claude message thread spans the switchover?**

Yes, that setup breaks the rule for threads. A message thread is a Claude API beta (header `message-threads-2026-08-12`) that links a create request and its continue requests into one stored conversation. Server-side fallback, set with the `fallbacks` field, is all or nothing within that thread: every request carries the field, or no request does.

Have the gateway decide at the create request and apply the same choice to all later turns, whatever the clock says. Unlike `system` and `tools`, which are sent only at creation, `fallbacks` has to appear again on each continue request of a thread that uses it.